**Did an agent at Balyasny really go through 90,000 database tables for a single analysis?**

Yes, according to Charlie Flanagan, Chief AI Officer of Balyasny Asset Management. He described the case in an interview Anthropic published on September 17, 2026, when asked what Claude Fable 5 had made possible for the firm. An agent on BAMAgent, Balyasny's internal platform for deploying agents into approved workflows, ran a tax-loss harvesting analysis. It explored 90,000 database tables, found the relevant mutual fund holdings data and built its own weighting system. The firm's team then reviewed the work, and Flanagan said the result was more comprehensive than what a traditional approach would have produced.